# Where a Cowork task runs and where its files live

Cowork in the Claude apps handles tasks that run code or work with files. Two separate questions decide how such a task behaves: where the task itself runs, and where the files it uses are kept.

The first answer depends on the message box. When it has no separate **Chat** and **Cowork** options, chat and Cowork are combined, and a task started in a conversation runs in the cloud whether it began on desktop, web, or mobile. People on Pro, Max, and Ultra plans have no setting that changes this location. The legacy experience works differently: on Team and Enterprise plans whose message box still shows **Chat** and **Cowork** as separate options, a session can run in the cloud or on a member's computer.

The second answer is that running in the cloud does not move a person's folders there. They remain on the computer. Claude's access to them has three conditions: the folder has been connected, the access goes through the Claude Desktop app, and the app is open at that moment. If the work in the cloud calls for one of those files, Claude fetches a copy of that single file rather than the folder around it.

The folder boundary has exceptions. Computer use, in which Claude clicks, types, and navigates the screen directly, is not confined to connected folders. Desktop extensions and local MCP servers are not confined to them either. The list of connected folders therefore describes Claude's folder access, and it does not describe everything those three features can reach.